The first request from a podcast show-notes generator came back as a `400 invalid_request_error` that named two models. Its developer wanted a quick model to write the notes while a stronger one supplied direction, and had swapped their places.

The Claude API's advisor tool (beta, header `advisor-tool-2026-03-01`) uses two separate `model` fields in a Messages API request. The top-level `model` holds the executor, which does the task. The `model` inside the advisor tool definition holds the advisor, which the executor consults mid-generation. The two must form a valid pair, and the API rejects any other combination with that 400 error.

Claude Opus 5.5 as executor does not accept Claude Sonnet 5.5 as advisor, but the reverse is valid. These request fields fix it:

```json
{
  "model": "claude-sonnet-5-5",
  "tools": [
    {"type": "advisor_20260301", "name": "advisor", "model": "claude-opus-5-5"}
  ]
}
```